In traditional development, how a change will be made, down to which files and tests, lives in the engineer's head or at best a ticket comment. Reviewers meet it only as a completed diff, and by then reworking it takes a long time. The alternative is a written plan that Claude produces from the approved design spec, spec.md, after interviewing the engineer, who fixes it ahead of any coding and commits it as plan.md. Claude only reads the codebase during this step. "The AI-native SDLC playbook" from Anthropic makes this mode, Claude Code plan mode, the default way to begin its Build stage.